A team that keeps its agent skills next to its code in GitHub does not have to upload them to use them with Claude Managed Agents. Skills can come straight from the repository's codebase. Two details govern this: discovery happens at the start of a session (one run of an agent), and the location searched is at the repository root. The directory in question is `.claude/skills`.